A video editor named Jun wants the sound and picture from his studio's Zoom review sessions written straight to the studio's own server by a program in the call, where his tools can work on them. His developer asks whether the bot should capture the media itself or leave recording to Zoom.

The Meeting SDK Bot (Linux) guide in the partner-built Zoom plugin for Claude says to use raw recording when the bot must process or persist media itself, for example when it writes its own audio and video files. The path is `StartRawRecording()` plus the raw audio and video delegates, the interfaces through which the bot receives media: `IZoomSDKAudioRawDataDelegate` and `IZoomSDKVideoRawDataDelegate`. The skill for it is `zoom-meeting-sdk` (Linux). The guide's other mode, cloud recording, is for retrieving Zoom-managed assets after a meeting, which is a different requirement from Jun's.